Green text on a white cell signals a reference from another tab, black text on white signals a calculated value, and blue text over a light green fill signals user-entered data. These pairings show how font color and fill color combine in an Excel data pack when fills are applied. The idea behind them is stated as "Font color tells you WHAT it is. Fill color tells you WHERE it is (if used)," a line from the datapack-builder skill in Anthropic's Investment Banking plugin.